Priya Raman tracks AI spending for a logistics company. Every team's model traffic passes through one LLM gateway, which expects an internal application ID on each request, and she wants calls from Excel and Word to carry one too.

The Claude Office add-in handles this with `inference_headers`, a key in the manifest generated by `/claude-for-msft-365-install:manifest`. Its value is a JSON object of extra HTTP headers, and the add-in attaches them to every request it sends to the gateway at `gateway_url`:

```bash
inference_headers='{"x-application-id":"app123"}'
```

The key exists for accounting and cost-allocation tags, so Priya's colleagues don't need a header-injecting proxy in front of the gateway. It applies only when a gateway is in use. If the company connected the add-in directly to a cloud, the headers would be ignored.